The Agent Skills specification, published at agentskills.io/specification, is the open standard that skills in Claude follow. Skills are directories of instructions, scripts, and resources, each with a `SKILL.md` file that defines when it activates and what Claude should do. Because the standard is open, a skill written for Claude also works in other tools, provided those tools adopt the specification.